Three situations in the Compliance API's daily Security posture check need a stand-in record identified only by its control: an attestation that was most likely cleared, an attestation as Failed missing from your store, and a stored `accepted_risk` whose entry has a `null` `attestation` with `passed`, `matches_profile`, or `exceeds_baseline`. The record suppresses further flags for that control until a newer activity comes in, the attestation appears, or a different row fits on two consecutive runs. These are the placeholders for rows 15, 11 and 9, in that order.